The control plane of the Claude API covers five resource types: agents, environments, skills, vaults and files. The Anthropic CLI (`ant`) is the recommended tool for them. Agents and environments in particular are relatively static, so they get defined, configured and debugged once per deploy or ad hoc. Day-to-day usage centers on `ant apply`, `list`, `retrieve` and `archive`, plus the `--debug` flag.